An operations manager at a design agency has blocked out a whole afternoon. His plan is to remove each employee from Claude, add them back under the new seat type, and send everyone a fresh invitation email.

He can cancel that plan. Admins do not need to reissue seats for the Claude Enterprise seat migration, in which Anthropic replaces Standard and Premium seats with a single Claude Enterprise seat. Seats convert in place. No invites need to be re-sent, and seats do not need to be manually removed and re-added.

A shorter task remains for after the conversion. He should verify the result, for example by confirming the seat count in Organization settings → Billing and spot-checking in Organization settings → Members that users hold the Claude Enterprise seat.